Diego leads a small sales team and is handed three separate lists after every webinar: who signed up, who came, and what they did while they were there. Matching names across the lists takes an afternoon, and only then can he decide whom his reps should call.

The Livestorm listing in the Claude marketplace addresses this matching. It states that "Claude cross-references registration, attendance, and session activity in a single conversation, turning raw event data into next steps for marketing and sales." That claim is the listing's own. With the Livestorm plugin added to Claude, Diego could ask for something like the listing's example prompt, "Show me which registrants attended more than 30 minutes of yesterday's webinar and rank them by engagement," which combines sign-ups, attendance time and activity in one request.